A teammate tells Noor, new to Claude Code, to "check the command" when her tool server won't start. She types `/` in the prompt and finds nothing relevant, because the word has three separate meanings.

- **Prompt commands** are reusable instructions invoked as `/name` in the Claude Code prompt, such as `/model` or `/compact`.
- **CLI subcommands** belong to the `claude` CLI, such as `claude mcp add`.
- **The `command` field** is part of a stdio MCP server entry. It specifies the executable that Claude Code launches to start the server.

The second and third uses are unrelated to the first. Noor's teammate meant the third: since her stdio MCP server isn't starting, she should check which executable its `command` field names.